**Q: How do I tell whether my Claude model pairing earns its keep, and is that a one-time test?**

Run it on your own workload against two single-model alternatives: the same model at lower effort, and the next model down running alone. Those are the fair comparisons for a two-model setup.

For an advisor pairing, where a smaller executor model consults a frontier model on hard decisions, the test is not one-time. Recheck it at every model release. A release moves the capability gap between the two models, which limits what the advisor can add, and it also moves the price ratio between them. A pairing that paid off with one set of Claude models needs fresh evidence with the next.